**Q: What effort do turns run at once the message that set it has been summarized away?**

They run at the request's top-level `output_config.effort`. If you don't set that, they run at the model's default. On-demand compaction on the Claude API (beta `compact-2026-09-04`) replaces earlier messages with a `compaction` summary block, and a per-message effort level set inside those messages isn't carried into it.

Say a message early in a debugging session set `xhigh`, and that message falls inside the summarized range. From the first request that uses the block, `xhigh` no longer applies. The fallback lasts until a later message sets a level again, so set one on a new message if you want it back.